**If I disable propagation in the Anthropic SDK, I lose its spans too, correct? That's why I've left it on, even though our HTTP instrumentation sends trace headers already.**

You keep the spans. The propagation option controls only the trace context and baggage headers that the Anthropic SDK adds to requests, and your situation is the one it suits. In Python:

```python
from anthropic import Anthropic

client = Anthropic(open_telemetry={"propagation": False})
```

The environment variable `ANTHROPIC_OPEN_TELEMETRY_PROPAGATION=false` does the same job. Every SDK offers the option except C#. Turning spans off is a different setting, `open_telemetry=False`.

Watch one side effect: passing `open_telemetry` in Python code overrides all `ANTHROPIC_OPEN_TELEMETRY*` environment variables, so keys you omit fall back to their defaults.